A catering company is closing for good at the end of wedding season, and its founder, Luis, is working through a list of recurring charges. One line is the Claude Team plan subscription that his event planners use. He has started removing people one by one, hoping that this will shut the whole thing down.

Removing a member ends that person's access immediately, and it is a separate action from canceling. The place to cancel an organization's Claude Team plan subscription is Organization settings > Billing. An Owner or Primary Owner navigates there to cancel, and Luis qualifies because he is the organization's Primary Owner. After he cancels from Organization settings > Billing, the company isn't charged for the next billing cycle, and the remaining planners can use Claude until the current cycle ends.